Task budgets are counted per agentic turn, also called an agentic loop. In this Claude API beta (header `task-budgets-2026-03-13`), a turn is everything Claude does in response to one user message that carries no tool results, and it can span several requests. The next such message opens a new turn with a fresh budget, as with this follow-up after the budget ran out:

```json
{ "role": "user", "content": "Continue." }
```

Today, history from earlier turns still counts toward the countdown for as long as it remains in the context.